A design that breaks a hard requirement is treated as disqualified, which is a different outcome from scoring poorly on a criterion. Mixing the two is described as a common error, so compliance with constraints is checked on its own and never folded into the weighted scores. This separation is a rule of the trade-study-report skill in Claude for Manufacturing, where a violation removes an option from the ranking and is never just a deduction.